A 400 error from the Claude API that opens with `'claude-opus-5-6' does not support tool types:` goes on to name the tool type that was refused. A computer use request gets this message when it declares an older version of the tool, such as `computer_20250124` or `computer_20251124`. Claude Opus 5.6 accepts none of the earlier computer use versions, and the request has to declare the toolset `computer_toolset_20260801` in their place.